To have Claude carry out a desktop task on a Mac with Anthropic's computer-use-best-practices quickstart (in the claude-quickstarts repository), a developer writes the task in plain language and passes it to the `computer_use` module. A safety banner appears first, a check of macOS permissions follows, and only then does the interactive session enter its agent loop. The example task moves the real mouse and keyboard, so it belongs in a disposable macOS virtual machine:

```bash
python -m computer_use "open TextEdit and type hello world"
```